A fitness-coaching chat app caps replies at a small `max_tokens` to keep them brief. The same cap is applied to the Claude API call that condenses months of check-ins, and that call keeps returning empty `content` with `stop_reason: "max_tokens"`.

The call is on-demand compaction (beta `compact-2026-09-04`), requested with `"compaction": {"type": "summarize"}`. When the summary is cut off, no `compaction` block comes back, so the request needs its own, larger allowance. The value should be 16,000 or more. On a streamed request, it should be 64,000 at `xhigh` effort and the model's output limit at `max` effort.

The coaching app sets these fields on the compaction request:

```json
"max_tokens": 16000,
"compaction": {"type": "summarize"}
```

The short cap remains fine for ordinary replies, because the larger figure concerns the compaction request.